A language-exchange platform created one record for a chain's north campus and another for its south campus, guessing that they were billed apart. North approved without trouble. South's administrator picked the same Claude organization and was refused with `user_profile_already_linked`.

In Linked billing (Claude Platform OAuth, a Beta Service), the customer selects which Claude organization to link while approving the app. The records are user profiles, which stand for customers in the developer's organization, and within one app an organization links to only one of them. Selecting an organization already linked to another of the developer's profiles gets the approval refused. The way to avoid this is to ask customers how their teams use Claude organizations and settle the mapping before the first link. Campuses that share an organization use one profile.